The Anthropic Privacy Center is where Anthropic describes its data retention periods. A user of a consumer Claude plan, such as Free, Pro or Max, can visit it to learn how long data is kept. Two other resources add further information on both retention and deletion: Anthropic's Trust Center and its Privacy Policy, which also specifies how long data stays in Anthropic's backend systems.